"Environment" in Claude Managed Agents (beta) names a configuration, specifically the definition of the sandbox where an agent runs. One create call is enough, and afterwards any number of sessions can point to the environment's ID. What they share is the configuration. The sandbox itself is per session: each one is given its own isolated, fresh Linux container.